Enterprise Frontier Safeguards, a beta offering from Anthropic, has an option called customer-owned storage, and Google Cloud Storage is one place it can live. With this option, the Sealed Safety Data of a workspace is kept in a bucket inside your own cloud account. The bucket belongs to you, but that ownership doesn't extend to reading the sealed contents: Sealed Safety Data isn't readable by your team.